The CLAUDE.md of the "Ship Your First Managed Agent" workshop, which teaches Claude Managed Agents, maps loosely worded requests to the workshop's four parts. Claude Code is told to "Match the intent, not the wording." Phrases like "get the agent online" or "start" mean Part 1; "give it a team of investigators" or "add multiagent" mean Part 2; "give it memory" or "make it remember" mean Part 3; and "let it write a postmortem PDF" or "add the report" mean Part 4. The word "next" selects the lowest-numbered part that is still a stub.